**Why a memory-enabled worker fails an item instead of skipping memory**

On a self-hosted Claude Managed Agents (beta) worker whose memory support is on, a session that attaches memory stores does not proceed memory-less for lack of a credential. `EnvironmentWorker` fails the work item in that case. The missing piece is the work item's per-session `secret`, which a per-session container normally receives through the `ANTHROPIC_WORK_SECRET` environment variable forwarded by its spawn script.